Before scheduling a Claude survey or saving it as a draft, an admin can see roughly how many answers to expect. The expected number of responses is shown together with the size of the chosen audience and the count of users active in Cowork or chat. These numbers come from the estimated reach panel, part of the setup flow under Analytics > Surveys. Surveys are a beta feature of Claude Enterprise plans.